A value that grows from `$485M` to `$1,205M` takes more room, and it may spill out of its text box or push the width of a table column. To catch such problems before the user does, the deck-refresh skill in the pitch-agent plugin of anthropics/financial-services tells Claude to visually check each slide it edited. The user also gets a closing report with the count of updated values and slides, the list of changes made, and the flagged items that were left unchanged.